CyberAgent is the subject of a Code with Claude session whose description says the company has driven the adoption of AI agents across the organization. Claude Code is named as one of those agents. By the description's account, CyberAgent did this without resorting to top-down mandates, and it preserved a culture in which engineers choose for themselves.